The two results of a measured latency search on a Claude API workload are the fastest eligible configuration at no more than the baseline's cost per task and the fastest eligible configuration overall. Eligibility includes sitting within the cost limit per task. Whenever that limit is no higher than today's cost, one configuration (model, effort and thinking, with its changes) fills both places. The report says so when this happens.